At a pet-adoption matching service, staff tick a "handled" box in a spreadsheet after looking at each conversation that automated safety monitoring flagged. The spreadsheet has no link to Claude Platform on AWS, and a developer wants the button in a new review tool to close the matter on the platform itself.

The Safety Cases API, which teams use to review flagged messages, has a route for this. Responding to a Safety Case closes it, and the IAM action `RespondToAccountComplianceReviewCase` authorizes the call:

```text
POST /v1/compliance/review/cases/{id}/respond
```

The developer grants `aws-external-anthropic:RespondToAccountComplianceReviewCase` with `Resource: "*"`, since the action is account-scoped. No policy can confine it to the cases of one workspace or one region, so the role can close any case in the organization. It belongs only with principals trusted with all of the organization's Safety Cases and flagged messages.